**Get Activity Summaries and List User Activity (Claude Platform Organization API)**

Get Activity Summaries and List User Activity are two analytics endpoints in the Claude Platform Organization API:

```
GET /v1/organizations/analytics/summaries
GET /v1/organizations/analytics/users
```

Get Activity Summaries, the first, returns organization-wide activity summaries for a date range. List User Activity, the second, returns per-user activity for a given day and uses cursor-based pagination. They differ both in level, the whole organization or each user, and in time span, a range of dates or one day.